**Q: I added browser tools through the Anthropic Python SDK and expected one tool called "browser" with an action parameter. Why am I getting calls named `navigate` and `left_click`?**

`browser_toolset_20260801` is a toolset, which is a single `tools[]` entry that declares a whole family of member tools. `navigate`, `screenshot` and `left_click` are three of those members. You register one entry, and each call arrives as a `tool_use` block whose `name` is the member being called and whose `toolset_name` is `"browser"`.

A block with `name` set to `left_click` and `toolset_name` set to `"browser"` is therefore a click request for your browser. To pick out browser calls in a reply, check `toolset_name`. To see which action was requested, read `name`.